Warning users to sign in again before their session runs out became configurable on third-party (3P) deployments of Claude Desktop with v1.14271.0, released 2026-06-18. To get this re-authenticate reminder, the administrator supplies the identity provider's session lifetime in managed configuration. The key that holds the value is `inferenceSessionLifetimeSec`.